While writing an event handler for a recipe-publishing agent, a developer notices that the permission outcome appears twice in one event. He starts writing logic to decide which copy wins if they disagree.

That logic is unnecessary in Claude Managed Agents. A tool-use event has a top-level `evaluated_permission`, the outcome of the permission check. When `evaluation.type` is `auto`, the policy under which the server evaluates each call, there is also a nested `evaluation.evaluated_permission.type`. The nested value always equals the top-level one:

```json
{
  "evaluated_permission": "deny",
  "evaluation": {
    "type": "auto",
    "evaluated_permission": { "type": "deny", "reason_code": "high_risk" }
  }
}
```

His handler can branch on the top-level string, which is also reported under `always_allow` and `always_ask`. The nested object is worth opening for what it adds, the `reason_code` on `ask` and `deny` outcomes. Note the shapes: the top-level field is a string, and the nested one is an object with a `type`.